**Can a tester set a $200 spend cap on my Linked billing app?**

*One of our test users wants plenty of headroom for trying things out before we go live.*

Not while the app is still short of live. Everyone who links an organization to a Linked billing app before it's live has to set a monthly spend cap, and that cap must be $50 USD or less. So $200 is over the limit, while $50 or a lower figure fits. The cap limits real spending, because Anthropic charges the test user's organization for the requests you bill to it. This rule is part of the Linked billing beta in Claude Platform OAuth.